**Q: Bought more seats for our Claude org. How do I get the SCIM users who were left out added?**

With seats now available, return to the Organization and access page under Organization settings in Claude and click "Sync now," which sits next to Directory sync (SCIM). That triggers a sync that provisions accounts for the users who hadn't yet been added as members. This is the fix for people who were assigned correctly in your Identity Provider and listed in the SCIM directory but didn't become members for lack of seats, so confirm the available seat count before clicking.